Claude Quickstarts, published on GitHub as anthropics/claude-quickstarts, is licensed under the MIT License. The README states this under its "License" heading and refers readers to the repository's `LICENSE` file for details. The project is a collection of quickstarts for building applications with the Claude API, each intended as a foundation that developers can build upon and customize for their specific needs.